**Memory tool and text editor tool: two file-based tools**

The memory tool and the text editor tool both deal with files, for different ends. With the memory tool, Claude stores and retrieves information across conversations in files you control. With the text editor tool, Claude views and modifies text files to debug, fix, and improve code. Each is an Anthropic-schema client tool in the Claude API: Anthropic publishes the schema, and your application executes the calls.